Interleaved thinking is not a prerequisite for multi-step tool use on Claude Platform. The feature, which lets supported models like Claude Opus 5.6 reason after a tool returns, affects only where thinking shows up in the turn. Claude can chain tool calls, one following another, with the feature active or without it. Without it, the thinking sits at the start of the turn; with it, thinking can also sit between the calls.